While reviewing a test run, an engineering manager sees that one of Claude's diagnoses of an old outage sent the problem to the wrong team. Her first instinct is to jot "routing was off" in the meeting notes and move on.

Under the replay evaluation in Anthropic's On-Call Kit (`eval/replay.md`), a note is not enough. The evaluation re-runs resolved incidents through the team's playbooks and grades the diagnoses that come out. Its rule, every time it is run, is that "a bad grade indicts a playbook file, and the finding is a proposed diff to that file — not just a note."

So the manager's job is to identify which playbook file produced the wrong routing and write the finding as a proposed diff, meaning a concrete change to that file's text. The rule holds during setup, during the shadow period and in every later run.